**Sending a local marketplace zip in the right form**

Checking a local copy of a marketplace means sending exactly one file part, with a file name, and nothing else. With the Python SDK:

```python
import anthropic

client = anthropic.Anthropic()

with open("marketplace.zip", "rb") as archive:
    report = client.organization.plugin_marketplaces.validate_archive(archive=archive)
```

This is `validate_archive` in the Claude Enterprise Plugins API. A body that is not `multipart/form-data`, two `archive` parts, no `archive` part, a part lacking a file name, or any extra form field earns `400`. Going above 32 MB in the part or in the declared body length earns `413`, after which the options are a smaller archive or validation by URL.